**Who can read an entry written to the Claude prompt cache**

Reaching an existing cache entry requires a request from the same organization, and on some platforms from the same workspace as well. Another organization gets no access even with a matching prompt. The request's prompt must also be identical up to the cache control point, so placing `cache_control` on any part of a Claude API prompt is safe. That matching is enforced by the cache key, a cryptographic hash of the prompt up to that point.